**Q: How does the Brand Voice plugin record that a cold email should sound different from a big proposal?**

It uses a Tone-by-Context Matrix. The guideline-generation skill in Tribe AI's Brand Voice plugin for Claude Cowork rates each context on formality, energy and technical depth, and adds an example phrase. The skill shows the layout with these illustrative rows:

| Context | Formality | Energy | Technical Depth | Example |
|---|---|---|---|---|
| Cold outreach | Medium | High | Low | "[example phrase]" |
| Enterprise proposal | High | Medium | High | "[example phrase]" |
| Social media | Low | High | Low | "[example phrase]" |

In that illustration, cold outreach is more energetic than an enterprise proposal but less formal and less technical, and social media has the lowest formality of the three.